Converting to PDF or to text is the first step when the file meant for Claude is an Excel budget sheet (.xlsx) or a Word memo (.docx). The reason is that both are binary formats, and binary formats like these are unsupported in the Messages API content block that carries documents. That block is the `document` block, so a pipeline that feeds it should convert such office files ahead of the request.